**Worked example: checking the day's schedule by voice on a busy street**

Dana is walking to a meeting and wants to know what is on her calendar without typing. She has the Claude app on her iPhone and has already connected Google Calendar to Claude. Voice mode, the feature for spoken conversations with Claude, fits the moment.

She opens the Claude app and looks at the text input field, where a microphone icon sits next to a sound wave symbol. The sound wave symbol is the voice mode icon, so she taps it, chooses a voice, and starts speaking. The same steps apply on Android.

Traffic and passing conversations surround her, and Claude is having trouble telling her voice apart from the background. Hands-free mode, the default in which Claude listens continuously, works best somewhere quiet, so Dana switches to push-to-talk mode. She now holds a button while she speaks and releases it when she is done. That gives her more control over when Claude listens, which makes the mode more reliable on busy streets, in crowded rooms, or near other people who are talking.

Holding the button, she asks, "What's on my calendar before noon?" Claude can use connected tools such as Gmail, Google Calendar, Google Docs, and Slack during a voice conversation, and it can also use web search. Using several tools at once can add a short delay, and not every result can be shown on screen.

Dana then decides to adjust how fast Claude talks. Still in voice mode, she taps the gear, which is in the top right corner on mobile, though on iPhone it appears at the bottom left in some chats. There she picks her preferred speed and could select another voice as well.